# Exercise and Solution: One Python Table for Memory Tool Messages

**Task.** A handler for the Claude API memory tool (`memory_20250818`) runs the file commands that Claude requests and answers each with text. Collect the recommended failure strings for `view`, `str_replace`, `insert`, `delete` and `rename` in a Python dictionary, and add the success string for `delete`. Then count the distinct wordings for a missing path.

**Solution.**

```python
MESSAGES = {
    "view.missing": "The path {path} does not exist. Please provide a valid path.",
    "str_replace.missing": "Error: The path {path} does not exist. Please provide a valid path.",
    "str_replace.none": "No replacement was performed, old_str `{old_str}` did not appear verbatim in {path}.",
    "str_replace.many": "No replacement was performed. Multiple occurrences of old_str `{old_str}` in lines: {line_numbers}. Please ensure it is unique",
    "insert.missing": "Error: The path {path} does not exist",
    "insert.range": "Error: Invalid `insert_line` parameter: {insert_line}. It should be within the range of lines of the file: [0, {n_lines}]",
    "delete.ok": "Successfully deleted {path}",
    "delete.missing": "Error: The path {path} does not exist",
    "rename.missing": "Error: The path {old_path} does not exist",
    "rename.taken": "Error: The destination {new_path} already exists",
}
```

**Discussion.** Three wordings cover a missing path. The short `Error:` form serves `insert`, `delete` and `rename`, with `rename` filling in `old_path`. `str_replace` extends that form with a request for a valid path. `view` makes the same request but is alone in dropping the `Error:` prefix.

The two match failures of `str_replace` start with "No replacement was performed" and then differ: a comma introduces the no-match case and a period introduces the duplicate case. `rename.taken` comes with a rule, which is that the existing destination stays intact. For `delete`, both strings apply to files and to directories.

These strings are recommendations. Claude reads whatever text the result holds, so an application may substitute its own. Failures go back with `is_error` set to `true`.